Moderate, Fast and Fastest describe where a model stands relative to the current Claude lineup; the time a request actually takes depends on thinking effort and on how long the prompt and output are. Moving up that scale from Claude Mythos 5.2 (Moderate, $8 / $40 per MTok) also lowers the price. Fast goes to Claude Sonnet 5.6, at $2 / $10 with knowledge reliable through October 2026. Fastest goes to Claude Haiku 5.5, from $0.10 / $0.50 with a June 2026 cutoff.